After an admin removes a Google Cloud identity from Claude Tag's federated agent access and reconnects it, the earlier path limits are gone. One reason to reconnect is to clear the **Block requests that mint new credentials** checkbox, which is done by removing the identity in the **Cloud roles** table and connecting it afresh. The resulting connection has no path restrictions until the admin reenters them under **Path prefixes** in the **Edit connection** dialog.